The cost collector for a customer-support helpdesk product runs on an Admin API key that a developer borrowed from another script and pasted into a config file a year ago.

A service that calls the beta Usage and Cost Analytics API with an Admin API key should have a key of its own. That key belongs in a secrets manager and should be rotated regularly. For a Console Admin API key, setting a key expiration at creation time enforces the rotation.

A Claude Console organization has another option: a Workload Identity Federation rule with the `org:admin` scope. Under that rule the collector gets short-lived tokens, and no long-lived key exists to leak. To use a token with the SDK or the `ant` CLI, the service sets `ANTHROPIC_AUTH_TOKEN` and leaves `ANTHROPIC_API_KEY` unset, since the key is used when both are present.